**Where do I find the arguments Claude picked for my function?**

*First project on the Claude Messages API. Claude decided to use my weather tool, great, but which city does it want? Do I have to dig that out of a sentence?*

The arguments arrive as a JSON object in the `input` field of a `tool_use` block, the content block that represents Claude's call. This one came from `claude-opus-5-6` after a question about packing for Lands End:

```json
{
  "type": "tool_use",
  "id": "toolu_01T1x1fJ34qAmk2tNTrN7Up6",
  "name": "get_weather",
  "input": { "city": "San Francisco" }
}
```

Each of the four fields has a job. `type` marks the block as a tool call, `name` says which tool, and `input` holds the arguments. Save `id`, since the `tool_result` you return repeats it as `tool_use_id`.